How do you drop thinking blocks from the transcript of a long-running agent on the Claude API? Use context editing, which removes content rather than summarizing it. It is in beta, so the call goes through `client.beta.messages.*` with `context-management-2025-06-27`. Strategies are configured under `context_management.edits`, and the one aimed at thinking blocks has this type:

```json
{"type": "clear_thinking_20251015"}
```

This is not a compaction type; compaction is a separate feature.